AirOps customers' results, as reported in Anthropic's case study on the Claude-powered content platform, cover three companies. Chime saw a 3x citation increase with an 89% time reduction in content creation. Carta quadrupled its quarterly top-of-funnel output from 5 to 20 articles, a 300% increase in content velocity, with a 75% citation rate on AirOps-built pages. LegalZoom cut its Reddit response workflows from 48 hours to under 30 minutes.